**`service_accounts.workspaces.add()`**

`client.beta.organization.service_accounts.workspaces.add()` grants a service account, a non-human organization member used for automation, a role in one workspace of a Claude Console organization. In the Python SDK (`anthropic>=1.1.0`) it takes the service account ID, a `workspace_id` and a `workspace_role` such as `workspace_developer`. The call needs the `org:admin` OAuth credential, since service account endpoints reject Admin API keys. If the account was created seconds ago, the call can raise `anthropic.NotFoundError` (404) and should be retried.

```python
grant = client.beta.organization.service_accounts.workspaces.add(
    service_account.id,
    workspace_id=workspace.id,
    workspace_role="workspace_developer",
)
print(grant.workspace_role)
```